**My manual Claude API loop in Python grabs the first tool request in a response and answers it. Now I have two tools. If several requests arrive at once, do I reply to each in its own message?**

No, they go back together. A response can hold several `tool_use` blocks (parallel calls), so walk through all of `response.content`, dispatch each call by tool name, collect one `tool_result` block per call, and send the whole list in a single user message. In this Python SDK example, `run_tool` is your function that picks the implementation by name:

```python
tool_results = []
for block in response.content:
    if block.type == "tool_use":
        result = run_tool(block.name, block.input)
        tool_results.append({
            "type": "tool_result",
            "tool_use_id": block.id,
            "content": json.dumps(result),
        })

messages.append({"role": "assistant", "content": response.content})
messages.append({"role": "user", "content": tool_results})
```

Each result's `tool_use_id` ties it to the call that produced it.